An application moving from `anthropic` Python SDK 0.x to 1.x can avoid rewriting each `import httpx` line, even though 1.x expects HTTP objects from the `httpx2` fork. A single call redirects the old module names for the entire process: `httpx` yields `httpx2`, and `httpcore` yields `httpcore2`. Afterwards the expression `httpx.Client is httpx2.Client` is true, so a client built under the old name is the type the SDK accepts. The call that produces this effect is `httpx2.alias_httpx()`.